# Timeline for administrators: Claude Desktop from October 6 to 9, 2026

**October 6, v2.26454.0.** Three changes to sign-in and permissions reached third-party (3P) deployments.

* *Gateway authentication.* `inferenceGatewayAuthScheme: "sso"` lost its end date in this release and later ones. Provided `inferenceCredentialKind` was not set, they went on treating `sso` as `inferenceCredentialKind: "interactive"` after October 7, 2026.
* *Shared computer logins.* Each person kept their own built-in and OAuth connector sign-ins. A different person signing in started with connectors disconnected, and the previous person's sign-ins were kept for their return.
* *Teams chat search.* In the Microsoft 365 connector it began to need `ChannelMessage.Read.All`, and searches without that permission returned a message with a consent link. Administrators were to grant Entra admin consent, set Access (`scope`) to the connector's existing permissions plus the new one, and have users reconnect.

In Cowork, computer use on macOS stopped editing or saving hidden files and folders in the home folder, such as `~/.aws` or `~/.vimrc`.

**October 7.** Releases earlier than v2.26454.0 still stopped accepting `inferenceGatewayAuthScheme: "sso"` on this date. Two computers with the same configuration could therefore differ according to the release that each one ran.

**October 8, v2.31226.0.** Cowork computer use on macOS was improved again. It ceased saving into hidden folders and typing into apps that were not responding, and text was no longer reported as typed when none had been.

**October 9, v2.31226.1.** One change shipped, for MSIX installs on Windows in third-party deployments: when the app updated, programs that a session had started through Git Bash ended instead of staying open.